**Why a new Claude Code session already uses tokens**

A fresh Claude Code session has tokens in use before anyone enters a message. Project and user instructions arrive through CLAUDE.md, or through AGENTS.md files that can take its place. Auto memory comes in from `MEMORY.md`, and the names of MCP tools, the descriptions of skills, environment info and the system prompt are loaded too. Choosing an output style or supplying `--append-system-prompt` text can increase the amount. All of this preloaded material sits in the session's context window from the start.